An IT administrator at a company on Claude Enterprise read in August 2026 that individual subscribers were getting fewer permission prompts in their coding assistant. His engineers wanted the same, and he needed to know whether it would arrive on its own.

As of Anthropic's August 7, 2026 announcement, Claude Code's auto mode, which screens tool calls with a classifier instead of prompting, remained opt-in on Claude Enterprise, the Claude API, Claude Platform on AWS, Amazon Bedrock, Google Cloud's Agent Platform, and Microsoft Foundry. The stated reason was to give admins time to review the change. Anthropic said it planned, working with its cloud partners, to make auto mode the default across all of these in the coming month and to stop charging for classifier overhead. In the meantime, Enterprise admins could make it the default through managed settings.